"Dark factory" is a term for a software process in which agents keep working without humans on the virtual factory floor. Anthropic's July 21, 2026 article on Datadog's Temper credits Simon Willison with popularizing it. The article applies the term to Datadog's work on Helix, its Kafka-comparable streaming service. The Helix dark factory uses Temper, the Datadog runtime that verifies agent-written specifications and deploys the systems they describe.